**Coming from other tunneling products, I expect to create the tunnel, build a CA, upload it and fetch a token as separate manual steps. Same story with Claude Platform's MCP tunnels?**

One command covers that sequence. In MCP tunnels on Claude Platform (research preview), `setup init`, a subcommand of the `setup` binary in the `mcp-proxy` image, first attaches to an existing tunnel, or creates one if you supply no tunnel ID. It then generates a certificate authority (CA) and a server certificate, registers the CA, retrieves the tunnel token, and writes everything to the output destination. With Docker Compose, run it as `docker compose run --rm setup init` plus your flags.